**Q: Syntax for `/design-system` in Anthropic's Design plugin?**

The command takes a mode and then a target. The design-system skill's argument hint is "[audit | document | extend] <component or system>", and there are three modes:

```
/design-system audit                    # Full system audit
/design-system document [component]     # Document a component
/design-system extend [pattern]         # Design a new component or pattern
```

Use `audit` to run a full audit of the system. With `document`, name the component that needs documentation. With `extend`, name the pattern, and the skill designs a new component or pattern. The skill ships in the Design plugin of Anthropic's knowledge-work-plugins repository on GitHub.